# Go or no-go review: one Amazon Bedrock service, from Claude Sonnet 5.5 to Claude Sonnet 5.6

A drafting assistant calls Claude Sonnet 5.5 through the `bedrock-mantle` endpoint of Amazon Bedrock and uses token counting. The review has four gates.

**Gate 1: request changes.** Claude Sonnet 5.5 is the starting model with the shortest path. Its two biggest changes on Claude Sonnet 5.6 are that thinking can no longer be disabled and that edits to earlier turns produce errors by default. Default effort, the setting that controls how much the model thinks, drops from `high` to `medium`. The price per token stays the same. Pass when the code neither disables thinking nor rewrites earlier turns.

**Gate 2: endpoint.** Check the supported models of `bedrock-mantle`. If Claude Sonnet 5.6 isn't among them, the service has to call `bedrock-runtime`. Pass only after verifying support for the features in use, and do that before changing endpoints. Here the feature to verify is token counting.

**Gate 3: routing.** On `bedrock-runtime` the ID is `global.anthropic.claude-sonnet-5-6`, and `global` lets AWS send requests anywhere in the world. Pass if worldwide routing is acceptable. A service whose requests must stay in one geography needs that geography's prefix, and Claude Sonnet 5.6 might not take it, so check the accepted prefixes first. For a deployment on Microsoft Foundry, the comparable setting is the hosting option, which determines where prompts are processed.

**Gate 4: dependencies.** If the code refers to the model through an SDK constant and the build can't find one for Claude Sonnet 5.6, update the SDK to its latest version and rebuild.